**Decision Guide: Acting on Cost Basis Status in TRES Finance**

The tres-cost-basis skill in the TRES Finance plugin for Claude Code has Claude check the state of the cost basis calculation before starting one. The check is a GraphQL query:

```graphql
query CostBasisGetStatus {
  costBasisGetStatus {
    status
    firstStartedAt
    lastFinishedAt
    updatedAt
  }
}
```

Four fields come back, and `status` decides what happens next. It takes one of three values.

**If `status` is `IN_PROGRESS`:** a calculation is already running. Claude should say so and offer to wait, in the skill's wording: "Cost basis calculation is currently in progress (started at [time]). Would you like me to wait for it to finish?"

**If `status` is `DONE`:** a calculation has finished, and the choice belongs to the user. The prompt is "Cost basis was last calculated on [lastFinishedAt]. Would you like to recalculate now, or view the existing results?"

**If `status` is `ITEM_NOT_FOUND`:** the organization has never calculated cost basis. The skill directs Claude to go straight to triggering the calculation.

A calculation is therefore triggered either when the user confirms or on a first-time run. After the trigger, the status is checked repeatedly, at intervals of roughly 10 seconds, until the value becomes `DONE`. At that point the skill tells Claude to continue automatically and present two things: the cost basis results for each asset and the financial issues.